Building and deploying a production-grade agent at scale was the subject of one session at Code w/ Claude 2026, which taught the fundamentals of that work. Alongside those fundamentals, the audience heard from industry leaders about the future of agentic infrastructure. The session was titled "How to get to production faster with Claude Managed Agents", after the Managed Agents offering on the Claude Platform.